Owen runs a small café and asked Claude, "Show me how price affects demand." He received a fixed picture. What he had hoped for was something where he could nudge the price up and down and watch the result move.

The wording of the prompt shapes the inline visual, which is the diagram, chart or interactive piece that Claude builds within its chat answer. A plainer description tends to get a static image. Words like "interactive," "let me adjust," or "something I can play with" steer Claude toward sliders and controls.

Owen can rephrase: "Show me how price affects demand with something I can play with. Let me adjust the price." In an orbital mechanics example, the phrase "interactive, dynamic visualization" was what produced a mechanism that the student could run.